Maintenance logs for one elevator-service customer add up to about 350K tokens, and the developer of a fault-history assistant keeps throwing away the oldest entries so the prompt can go to Claude Haiku 4.5.

That trimming exists because of the context window, the amount of input a model can take in. Claude Haiku 4.5 (`claude-haiku-4-5`) has a 200K window, so a prompt longer than 200K tokens does not fit. The other 17 current Claude models each have a 1M-token window, five times as large, and 350K tokens fit in any of them. Three of those 17 are the Mythos models, which only verified organizations can use. Changing the model ID to `claude-haiku-5-5`, or another such as `claude-opus-5-6`, lets the whole log go in. The Python SDK's Models API reports the live window size:

```python
m = client.models.retrieve("claude-haiku-5-5")
m.max_input_tokens   # context window (int)
```